**`/login` and `/logout` in Claude Code**

`/login` signs you in to your Anthropic account from inside a Claude Code session, and `/logout` signs you out from that account. Type either one at the start of your message, since Claude Code recognizes a command only in that position.

```
/login
/logout
```